**I've handed Claude Duet the chores I normally do, and it's going well. How do I get something new out of it instead of the same list done faster?**

Step back and ask what your to-do list is ultimately for. Sending a newsletter, following up on leads, and asking for referrals look like three jobs, but all of them serve one aim: finding new clients.

You probably picked those particular tasks because you had the time and skills to finish them, and other tasks could reach the same goal by a different route. AI has different strengths, so you can request different kinds of work. Give Claude Duet, the proactive agent, that true underlying goal and let it figure out the best way there using its own strengths.